Claude Platform on AWS stands apart from the two Amazon Bedrock offerings in its support for Anthropic's SDK tool runner, which runs a developer's tools when Claude calls them. It lists the tool runner for Managed Agents as well as the Messages API, both in beta and for all models. Amazon Bedrock and Amazon Bedrock (bedrock-runtime) list the tool runner for the Messages API only, also in beta and for all models.